**Q: We never touched any Auto mode gateway setting, yet since updating Claude Desktop some Code turns stall for five minutes or fail. Doesn't an unset key mean off?**

For this key it no longer does. A breaking change in Claude Desktop v6.28899.2 (2026-11-19) made `inferenceGatewayAutoModeServerChecks` on when unset. On Gateway connections, your gateway's provider then runs Auto mode's safety check, and requests carry session details.

That explains both symptoms. If no result comes back, Code waits five minutes for someone to pick Continue, and then ends the turn. If the gateway refuses these requests with a 401 or 404, the turn fails. Check that your gateway passes these requests through. Setting the key to `false` keeps the built-in check after users relaunch, until Claude Code drops it, but the key must stay out of `gateway.yaml`.